Claude Opus 4.5 through Claude Opus 4.8 have thinking off by default on the Claude API: each thinks only if the request sets `thinking`. The accepted mechanism varies by version.

| Model | ID | Mechanism |
| --- | --- | --- |
| Claude Opus 4.8 | `claude-opus-4-8` | Adaptive only |
| Claude Opus 4.7 | `claude-opus-4-7` | Adaptive only |
| Claude Opus 4.6 | `claude-opus-4-6` | Adaptive or manual |
| Claude Opus 4.5 | `claude-opus-4-5-20251101` | Manual only |

Adaptive means `type: adaptive`. Manual means legacy extended thinking, `type: enabled` with `budget_tokens`. Claude Opus 4.5 is deprecated on Anthropic-operated platforms.